**The `anthropic_beta_claude_tag_slack_workspace` data source**

This data source shares its type name with the workspace resource in Anthropic's Terraform provider. Given Slack's workspace ID, it finds the `slws_` ID that Claude Tag (beta, Claude Enterprise only) uses, and the resource takes that result as its `id`:

```hcl
data "anthropic_beta_claude_tag_slack_workspace" "main" {
  find_one_by = {
    slack_workspace_id = "T01ABCD2EFG"
  }
}

resource "anthropic_beta_claude_tag_slack_workspace" "main" {
  id = data.anthropic_beta_claude_tag_slack_workspace.main.id

  settings = {
    enabled = true
  }
}
```

The first apply permanently clears stored settings missing from `settings`.